**Q: I just imported my exchange history into Summ and I'm impatient to see the results. How do I know the data is all there before I trust the totals?**

Ask your AI assistant to check the sync. With the Summ connector from the Claude marketplace, you can have the assistant confirm that an import has finished syncing before you rely on the numbers. Summ builds its crypto tax reports from the transaction history of exchanges, wallets and blockchains, and the connector gives the assistant direct access to your Summ account. A sensible order is to confirm the sync first and then ask about your capital gains, income or inventory reports.